Nadia's coding agent, guided by the `mcp-server-dev` skills, has just generated the skeleton of a Model Context Protocol (MCP) server for her bookshop's order system. She is unsure what stands between this scaffold and something other people can find and use.

Her first job is to iterate on the tool descriptions and the error handling. Testing and shipping follow, with three steps available:

1. MCP Inspector lets her test the server's tools, resources and prompts interactively.
2. She wires the server into an MCP client through local or remote configuration.
3. Publishing to the MCP Registry makes the server discoverable.

For Nadia, that means refining how the order-lookup tool is described, exercising it in MCP Inspector, connecting a client, and then publishing to the MCP Registry so that others can find the server.